A workspace can have no record of Anthropic personnel's access even though another workspace in the same organization has one. Recording is activated workspace by workspace on Claude Platform, Claude Platform on AWS and Claude Models on Google Cloud (Anthropic managed), and the remaining workspaces are left out unless the whole organization has it on. Offering Enterprise Frontier Safeguards to customers brings separate rules, limited to the organization that carries those customers' traffic. The feature scoped this way is Access Transparency.